Marcelo, an analyst on a Mac, uses his company's third-party deployment of Claude Desktop. After an update, any Cowork task that worked on his reports folder refused to start and showed an error with a folder path in it.

This matched a change in Claude Desktop v6.28899.6 (2026-11-20). On macOS and Linux, connected folders, the folders that a person gives Cowork to work in, stay closed while the app can't open a folder that it has to check. During that time, where file tools run on the person's own computer, as they do in third-party deployments, tasks with a connected folder don't start. The error names the folder to fix, so Marcelo's next step was to read that path and resolve whatever kept the app from opening it.